Claude Duet, Anthropic's proactive agent app designed around Claude Opus 5.5, follows a daily pattern. Each morning it sends the user a short brief covering the most important items across their connected apps. Throughout the day it keeps tabs on those same apps, and it messages the user only when something needs their attention.